To see the fair market value adjustments recorded in TRES Finance, Claude asks for each one's `unitPrice`, `currency`, `isImpairment` flag and asset class. The nested `appliedCostBasis` field adds `totalCost`, `revaluedCostAdjustment` and the `internalAccount`. The request passes `limit` and `offset`, an `assetClassId_In` list, and `ordering: "-timestamp"`. The tres-cost-basis skill of the TRES Finance plugin for Claude Code gets all of this from the `reevaluation` query.

```graphql
reevaluation(
  limit: $limit,
  offset: $offset,
  assetClassId_In: $assetClassId_In,
  ordering: "-timestamp"
) {
  results {
    unitPrice
    currency
    isImpairment
    assetClass { id symbol }
    appliedCostBasis {
      totalCost
      revaluedCostAdjustment
      internalAccount { id name }
    }
  }
}
```